`needs_revision` is the verdict that keeps an outcome's loop going in Claude Managed Agents (beta). An outcome is a task defined with `user.define_outcome` and scored against a rubric by a separate grader. When a `span.outcome_evaluation_end` event arrives with `result: "needs_revision"`, the agent begins another iteration, working from the per-criterion gaps that the grader feeds back. The client does not have to send a "keep going" message, because the agent already continues until the outcome reaches a terminal result.